`option.WithConfigQuiet` is deprecated in the Anthropic Go SDK v2, the release line for Claude API version `2026-10-21`. In v1 its job was to suppress a warning that the SDK logged about credentials. Version 2 no longer logs that warning, so the option has nothing to silence and now does exactly what `option.WithConfig` does.